An automatic resume on a message thread (beta) in the Anthropic Python SDK is a follow-up request that continues a turn that stopped early. Once an automatic resume fails, or you leave its stream, trying again starts the call over. Output is then billed again, and tools can run again. If you gave the thread a resumption token and the thread didn't keep your message, pass the token again.